**Q: I copied a Claude Code `Notification` hook and its `matcher` is just `""`. That looks like a blank I forgot to fill in. Will the hook fire at all, and when?**

The empty string is intentional and valid. Claude Code fires the `Notification` event when Claude is waiting for your input or permission, and an empty `matcher` makes the hook run for all notification types. Paired with a desktop notification command, it lets you work on other tasks without watching the terminal.

To narrow it, set `matcher` to a notification type, and the hook fires only for that event. For example, `"matcher": "permission_prompt"` fires when Claude needs you to approve a tool use or a sandboxed command's network request and the prompt has waited about six seconds.